**Q:** `issue_refund` with async tools on the Claude Messages API. Which inputs, and what do I return when nobody approved it?

**A:** Give it one input, the refund's ID. The function behind the tool looks up the approval for that refund in your records. If there is none, it issues nothing and your application returns a `tool_result` with `status: "failed"`. This matters because async tools let Claude keep working while another call is marked `status: "running"`, so the refund call can arrive before its approval. A block can't have both `status` and `is_error`, so leave `is_error` off that result. In this Python sketch, `approvals` and `pay_out` are your own code:

```python
def issue_refund(refund_id):
    if refund_id not in approvals:
        return None  # send a tool_result with status "failed"
    return pay_out(refund_id)
```